# Runbook: rotating the signing key of a Claude Tag JWT credential

This runbook covers Claude Tag Bundle credentials whose `auth.type` is `oauth2_jwt_bearer`. For these, Claude Tag signs a JWT as described in RFC 7523, exchanges it for an access token at the HTTPS URL in `token_endpoint`, and sends the token to the outside service. The fields `audience`, `issuer`, `scope` and `subject` supply the `aud`, `iss`, `scope` and `sub` claims. Setting `scope` or `subject` to null sends no such claim.

1. **Prepare the key.** `private_key` takes an unencrypted RSA private key in PEM format. The API never returns it.
2. **Verify the token URL before sending.** A new key sent on its own keeps the current `token_endpoint`, so confirm that this URL is the one you expect.
3. **Call the Claude API's beta Update Bundle Credential endpoint.**

```bash
jq -n --rawfile pem new-key.pem \
  '{auth: {type: "oauth2_jwt_bearer", private_key: $pem}}' |
curl https://api.anthropic.com/v1/organizations/claude_tag/bundles/$BUNDLE_ID/credentials/$CREDENTIAL_ID \
    -H 'Content-Type: application/json' \
    -H 'anthropic-version: 2026-10-21' \
    -H 'anthropic-beta: experimental-claude-tag-2026-10-21' \
    -H "Authorization: Bearer $ANTHROPIC_API_KEY" \
    -d @-
```

The claim fields are omitted from this request, so they keep their values.

**Adjusting JWT validity in the same request.** Add `jwt_lifetime_seconds` to `auth` to set how long each JWT is valid. The accepted range is 1 to 3,600 seconds, and null puts it back to 300.

**Adjusting it later.** A later request that changes the lifetime, a claim or the token URL still needs `private_key`. The key is required whenever another `auth` field changes, and also whenever the update lets the credential match requests that it did not match before.